**My async check came back with the right job ID and says it passed. It goes to Claude in a `user` message, so can I trust it and treat it as the go-ahead for a deploy?**

Neither assumption holds with async tools on the Claude API. A late result, the output you send for a call previously answered as running, is still tool output. Repeating the job ID doesn't change that, so handle it as untrusted.

The `user` role doesn't make it consent either. Your application sends that message to deliver results, and it must not be counted as the user's approval of a risky call such as a deploy or a payment. Enforce approvals and checks like these in your own code.